**Is the Claude API's user profiles endpoint HIPAA-eligible? A teammate assumes it can hold any customer details.**

Your teammate is mistaken on one category. The user profiles API isn't a HIPAA-eligible service, so protected health information (PHI) must not be included in a user profile.

A user profile is the record, created with `POST /v1/user_profiles`, that lets Anthropic tell one end customer's API traffic apart from other traffic. The PHI rule covers the whole profile, so keep such information out of `name`, `metadata`, and `external_user_details` alike. Doing so doesn't stop the feature from working, because creating or using a user profile doesn't require identifying information about the end customer.